**With outbound traffic locked down, is there still an exit path for data?**

*I limited the network and trimmed the fetch domain list. As far as I can tell, anything I load into the sandbox is now sealed in. Am I missing a route?*

Yes: the agent's own output. In Claude Managed Agents (beta), an agent can place any data it is allowed to read into its reply or into tool output, even with your network settings in place.

Limited networking and the `web_fetch` domain list address a different path, such as a `bash` command posting a file to an outside host. Like the other security settings, they lower the risk and do not remove it. If some data must never leave the sandbox, do not put it there.